**Checking bank records against a ledger**

Someone who has bank exports on one side and ledger files on the other needs three things done: transactions paired across the sources, mismatches called out, and the results written up. Handing both sets of files to Claude Cowork, the workspace inside Claude, covers all three. Claude does the cross-source matching, marks each discrepancy, and delivers a reconciliation report with annotations, which the person can then review and refine.